**Q: How do I test a Zoom Meeting SDK upgrade? Any recommended routine?**

Use a dedicated branch, run the automated tests, and then check features by hand. That is the routine in the SDK Upgrade Guide of the partner-built Zoom plugin, in Anthropic's knowledge-work-plugins repository. Its commands create an upgrade branch (`sdk-upgrade-v3` is the example name), install the latest package and run the tests:

```bash
# Create upgrade branch
git checkout -b sdk-upgrade-v3

# Update package
npm install @zoom/meetingsdk@latest

# Run tests
npm test
```

The manual pass that follows covers five areas: joining a meeting, audio and video functionality, screen sharing, recording if the app uses it, and custom UI features.